On a `platform_webhook_endpoint_created` activity from the Claude Compliance API (`GET /v1/compliance/activities`), `workspace_id` is the tagged ID of the workspace that the new webhook endpoint belongs to, for example "wrkspc_01HX...". The field is optional and nullable. It is left out whenever no workspace was recorded. An organization webhook endpoint is one such case, since it belongs to the organization and not to a workspace.